**Incomplete intake data in the quote-build skill**

The quote-build skill in Anthropic's Claude for Manufacturing plugin prices make-to-order jobs. Its first step is to load the intake form, the record of a customer's request produced by the `customer-inquiry-intake` skill. The skill treats each kind of gap in that form differently.

The narrowest gap is a line item with no quantity or no material. Claude is told to refuse that line, quote the others, and list what is blocked and why. In the skill's own illustration, a 40-line request for quotation with one underspecified item yields 39 prices and one question, not silence.

A missing `field_sources` entry is more serious, and Claude blocks. That field carries provenance, and without it the estimator cannot check a number against the customer's package. A quote resting on an unsourced field is one that nobody can defend.

Commercial terms, meaning payment, freight, packaging and liability, go into the quote as given when the form states them. A null term is quoted against the plant's standard, with the assumption named on the exclusions list and the missing-register row kept, so the gap is never filled silently. If `customer-inquiry-intake` flagged a stated term as clashing with the plant's standard, that flag also goes onto the exclusions list.

Quantity breaks and ambiguities follow the same discipline. When `quantities` holds a single entry but the ambiguous register shows that the customer asked for breaks, Claude quotes what is there, says plainly that the breaks were not captured, and invents no quantity points. When `ambiguous_register` has an entry on a field the quote depends on, Claude quotes against one value, says which one, and states the other explicitly.